**Keeping one conversation going in the Python Agent SDK**

A follow-up question only makes sense if the earlier exchange is still in context. Python Agent SDK programs get that continuity from a client object that holds the session open, mirroring what the TypeScript SDK's `query()` does internally. The class is `ClaudeSDKClient`, built with an optional `ClaudeAgentOptions` and an optional `Transport`, both `None` by default. Apart from the constructor, its methods are asynchronous.

```python
import asyncio
from claude_agent_sdk import ClaudeSDKClient


async def main():
    async with ClaudeSDKClient() as client:
        await client.query("What's the capital of France?")
        async for message in client.receive_response():
            print(message)

        await client.query("What's the population of that city?")
        async for message in client.receive_response():
            print(message)


asyncio.run(main())
```